`VerifyRole` in Anthropic's Enterprise Frontier Safeguards (EFS) CloudFormation template creates `anthropic-efs-${RoleDigest}-verify` (RoleDigest is the stack's 20-character value), used for "Test setup" and later checks on a customer-held Amazon S3 bucket. Its `ProbeUnderVerifyPrefix` statement applies only under `verify/` and `safeguards-data/verify/`:

```yaml
Action: ["s3:PutObject", "s3:GetObject", "s3:GetObjectVersion", "s3:DeleteObject", "s3:DeleteObjectVersion"]
```

The role reads the bucket configuration as well. Its `ReadInventoryManifests` statement lets it read the `manifest.json` and `manifest.checksum` files of inventory reports under `inventory/` and `safeguards-data/inventory/`.